**Our platform team owns the EKS cluster. What do I ask them for so my pod can federate to Claude?**

*I want the file-based token approach. I already have Claude Console permissions and an IAM role on the pod. Is there some Anthropic agent to install?*

The projected-token path for Claude API Workload Identity Federation (WIF) adds two requirements to the general WIF prerequisites: the cluster must have an IAM OIDC provider enabled, and you need `kubectl` access to it. Put both in your request.

As for an agent, the token comes from Kubernetes itself. The underlying mechanism is the same one used by Claude API WIF with Kubernetes: Kubernetes natively projects an OIDC-compatible token into the pod, and the Anthropic SDK reads it from a file path.